Members of a worker-owned web agency vote on every tool, and they favor open ones. They have just shipped a translation helper on the Claude API and need somewhere to inspect slow requests.

Claude's OpenTelemetry tracing follows a vendor-neutral standard, and three Anthropic partners are described as open or open source. Grafana Cloud is a fully managed open observability platform. Elastic offers observability built on open source. Langfuse is an open-source platform for agent observability and evaluation. If the agency wants something fully managed, Grafana Cloud's description fits; if it wants to evaluate agents, Langfuse's does.

Traces can go to these or to any platform that accepts the OpenTelemetry Protocol (OTLP). The lightest start is SDK tracing: install the Anthropic SDK and register a tracer provider, with no permission required. It records Messages API requests and token usage.